# Worked example: projecting a month of Zoom Video SDK cost

Zoom's Video SDK is billed in participant-minutes, the sum of each participant's session duration, according to the minutes-calculation guide in the partner-built Zoom plugin (anthropics/knowledge-work-plugins). This example runs the guide's cost calculator on an app that has used 30,000 participant-minutes by day 15 of a 30-day month.

The rates below are the guide's example values only. The guide says to check current Zoom pricing.

```javascript
// Pricing tiers (example - check current Zoom pricing)
const PRICING_TIERS = [
  { upTo: 10000, pricePerMinute: 0.0050 },
  { upTo: 50000, pricePerMinute: 0.0040 },
  { upTo: 100000, pricePerMinute: 0.0030 },
  { upTo: Infinity, pricePerMinute: 0.0025 }
];
```

**Projecting minutes.** `projectMonthlyUsage(currentUsage, dayOfMonth, daysInMonth)` extrapolates in a straight line:

```javascript
const dailyAverage = currentUsage / dayOfMonth;
const projectedTotal = dailyAverage * daysInMonth;
```

Here the daily average is 2,000 and the projected total is 60,000. That total goes to `estimateMonthlyCost` to produce `projectedCost`.

**Pricing the minutes.** `estimateMonthlyCost(participantMinutes)` uses graduated tiers, so each band of minutes is charged at its own rate:

```javascript
for (const tier of PRICING_TIERS) {
  const tierMinutes = Math.min(remaining, tier.upTo - previousLimit);
  if (tierMinutes <= 0) break;
  
  totalCost += tierMinutes * tier.pricePerMinute;
  remaining -= tierMinutes;
  previousLimit = tier.upTo;
}
```

| Tier | Minutes billed | Example rate | Cost |
|---|---|---|---|
| Up to 10,000 | 10,000 | 0.0050 | 50 |
| Up to 50,000 | 40,000 | 0.0040 | 160 |
| Up to 100,000 | 10,000 | 0.0030 | 30 |

No minutes remain after the third tier, so the loop breaks at the fourth. The function rounds the total to two decimals and returns `estimatedCost` of 240 with `currency: 'USD'`. Had usage passed 100,000, the final tier's `upTo: Infinity` would have absorbed every remaining minute.